`permissionDecision` is optional when a Claude Agent SDK `PreToolUse` hook returns `updatedInput`, the replacement arguments for a tool call. Without it, the modified input still applies and goes through the normal permission evaluation. Setting it to `'allow'` auto-approves the modified input, and setting it to `'ask'` shows the modified input to the user for approval. Avoid `'defer'`, which drops the change. This TypeScript return omits the field:

```typescript
return {
  hookSpecificOutput: {
    hookEventName: "PreToolUse",
    updatedInput: { command: "new command" }
  }
};
```